A bioinformatician has 300 designed proteins to fold against a target, and his draft script submits one cluster job for each of them. The batching rule of binder-gauntlet, the binder design workflow in Anthropic's `anthropics/life-sciences` repository, says to restructure that. The rule is one tool run (or job) per tool per batch, never one per candidate. There are two reasons. Loading a model takes longer than scoring one more complex, so a run per candidate repeats the expensive part every time. On a cluster, every job also pays for scheduling and image start-up. Batches of 50–200 candidates are a good unit. With 300 candidates he could make three batches of 100 and launch each tool once per batch, which means three jobs for a given tool where his draft had 300.